**How can I pick out the Claude Tag changes that came from our automation? The events look the same as the ones from claude.ai.**

Look at the actor. When a change comes through the Claude Tag API (beta, Claude Enterprise organizations only), the Activity Feed event's actor is an `api_actor`, and it carries the `apikey_` ID of the Enterprise Admin API key behind the request.

Event names won't help much here, since a change generally records the same events whether it was made with the API or in claude.ai. Filter for an `api_actor` whose `apikey_` ID matches the Enterprise Admin API key that your automation uses.